A failed signature check ends the switch early when an MCP tunnel install in Claude Enterprise moves to a certificate authority (CA) that setup added: you go no further and leave every CA unrevoked. The check asks whether the stored server certificate was signed by the stored CA. It is `openssl verify` from OpenSSL 3, and it must print `OK`. The Helm form overwrites any local `ca.crt` and restarts the deployment only on success. For research preview tunnels, release 3.0.0 is the minimum.

```bash
kubectl -n mcp-tunnel get secret mcp-tunnel -o jsonpath='{.data.ca\.crt}' | base64 -d > ca.crt
kubectl -n mcp-tunnel get secret mcp-tunnel -o jsonpath='{.data.tls\.crt}' | base64 -d |
  openssl verify -no-CApath -no-CAstore -CAfile ca.crt &&
  kubectl -n mcp-tunnel rollout restart deployment/mcp-tunnel &&
  kubectl -n mcp-tunnel rollout status deployment/mcp-tunnel
```